A developer is pitching a code-review-and-fix service for mobile teams, built on Claude Sonnet 5.5. His manager asks how much it matters that the agent pays full input price for the same context on each turn.

Prompt caching bills that repeated context as cache reads. Anthropic re-priced Claude Sonnet 5.5 runs on 478 SWE-bench Pro coding problems without caching, charging all input tokens at the input price and leaving output unchanged. With Sonnet 5.5 cache reads at $0.10 USD per million tokens, the uncached cost was 3.1 times the cached cost at `high` effort (the default) and 2.4 times at `medium`. At the launch cache-read price of $0.20 USD, the `high` factor was 2.8. A task's first request was priced as a cache write.

He should enable caching and quote the factor matching his effort level and price, labeled as a benchmark result.